Dana runs IT for a logistics startup with a Claude Console organization. Her onboarding script invites new hires, and she has exported an admin token for it, yet the script keeps authenticating with the API key that her shell profile sets.

The cause is credential precedence. When both `ANTHROPIC_API_KEY` and `ANTHROPIC_AUTH_TOKEN` are set, the SDK and the `ant` CLI send the API key. With the Claude Admin API, the examples that invite people or add, change, or remove members send an access token from `ANTHROPIC_AUTH_TOKEN`. In a Claude Console organization, sensitive actions such as inviting a member accept only an access token with the `org:admin` scope by default.

Dana has the admin role, so she clears the key, signs in with the latest `ant` CLI, and exports the token:

```bash
unset ANTHROPIC_API_KEY

ant auth login --profile admin --admin
export ANTHROPIC_AUTH_TOKEN=$(ant auth print-credentials \
  --profile admin --access-token)
```